Counting open seats on a theater's seating chart takes an agent dozens of steps, and its developer would rather have Claude run one script on the page. The browser's container can currently connect to the whole internet.

The member, or action, for this is `javascript_exec` in the browser toolset, in beta in the Claude Python and TypeScript SDKs for models including `claude-mythos-5`. It is off by default, needs a `confirm` approval callable, and should stay off in this setup. A script can ship the page's content to any address within the browser's reach.

Egress rules come first: network limits that let the browser connect outward only to the hosts that the task needs. Have the container's network enforce them, block private and link-local address ranges, and allow DNS only to the container's resolver. With a hosted browser, the provider controls egress and your own policy doesn't apply there.